**Why a Claude apps gateway needs spend limits**

A Claude apps gateway, by default, forwards all inference through one shared upstream credential. The provider sees only that credential, so its bill attributes every dollar to it and says nothing about which developer ran which request. Amazon Bedrock offers an exception: per-developer AWS cost attribution changes how the bill is attributed there.

Spend limits give an organization control over that shared credential. A spend limit caps how much each developer can spend through the gateway in a given day, week, or month, and it can be set for one developer, for a group, or for the whole organization. Administrators set caps through an admin API, and the gateway enforces them live on inference requests.

Turning the feature on takes two steps: add the `admin:` block to `gateway.yaml`, then restart the gateway. After the restart, the gateway serves its admin API at `/v1/organizations/spend_limits`. A `POST` to that path with a body of `{scope, amount, period}` creates a cap or updates an existing one.

To know how much each person has used, the gateway runs a usage meter. Once a response finishes, the meter reads its token counts and adds the cost to three counters: daily, weekly, and monthly. These amounts are estimates in US dollars. If a streamed response ends before the upstream sends its final token counts, the meter approximates the output at about four characters per token. For billing, reconcile against the provider's own usage reporting instead of treating the gateway's counters as an invoice.